**What happens to a Code of Conduct report in the MCP community**

A Code of Conduct report in the Model Context Protocol (MCP) community is triaged and answered, and it moves up to the Core Maintainers when the incident is serious or complex. Actions taken are recorded, while the details stay confidential. The people doing this also monitor channels such as Discord and GitHub Discussions and coordinate among themselves for consistent enforcement. If one of them is a party to an incident, that person steps aside and Core Maintainers receive the incident directly. They are MCP's Community Moderators.